**Question:** Compaction enabled, Python SDK. How do I get just the words to show the user?

**Answer:** Filter `response.content` by block type. With threshold compaction, the beta Messages API feature that summarizes older context at a token threshold (header `compact-2026-01-12`, edit type `compact_20260112`), the content list can hold a `compaction` block, which carries the summary. You want the block whose `type` is `"text"`:

```python
reply = next((block.text for block in response.content if block.type == "text"), "")
```

This expression returns the text of the first text block. When the response has no text block at all, the second argument to `next` gives you an empty string. Use that value for display only, and keep appending the complete `response.content` to your message history.